Channels in Claude Tag get their GitHub Enterprise Server repositories from bundles. A repository granted in a bundle is available to Claude in any channel where that bundle applies, which is also how access works for github.com. A person's own GitHub Enterprise connection has no effect in a channel; it is used in one-to-one direct messages.